`model-context-window-exceeded-2025-08-26` is a Claude API beta header for models earlier than Claude 4.5. By default, those models get a validation error when input tokens plus `max_tokens` exceeds the context window size. Sending the header opts in to the newer behavior: the API accepts the request, and if generation reaches the context window limit, it stops with `stop_reason: "model_context_window_exceeded"`.